The marketing lead at a language school notices that a rival school keeps appearing above hers in search, both in the ordinary results and in the ads. She wants to learn which phrases the rival shows up for and which ones it pays for. She also wants a view of search trends and of what the results page shows right now.

Keyword Research by Markifact, a plugin in the Claude marketplace, covers these questions through Markifact's Keyword Research MCP, the component that gathers its data. The listing says the MCP "finds the keywords competitors rank and bid on", which addresses both the rival's rankings and its ad bids. It also adds Google Trends and live search results. These three features come on top of the keyword metrics the MCP pulls, such as search volume, CPC (cost per click) and difficulty.